**Where the Anthropic Python SDK gets the API key**

A Python program can give its Claude API key to the SDK in two ways. One is to write the key into the call that builds the client. The other is to set the environment variable `ANTHROPIC_API_KEY` and pass nothing, because a client created without a key falls back to `os.environ.get("ANTHROPIC_API_KEY")`. Both routes go through the `api_key` parameter of the constructor `anthropic.Anthropic`.

```python
import anthropic

# Key passed directly
client = anthropic.Anthropic(api_key="🔑🔑🔑 Your API Key here! 🔑🔑🔑")

# Key taken from ANTHROPIC_API_KEY
client = anthropic.Anthropic()
```